**Q: My long Claude request on Google Cloud (Anthropic managed) died around the half-hour mark with nothing to resume from. I had Resumable Messages on. Isn't the timeout an hour?**

The default is an hour, but that platform can cut in sooner. The server timeout, meaning how long the API works on one request, is 60 minutes unless you shorten it. On Claude Models on Google Cloud (Anthropic managed), however, a request can end after 30 minutes. Because that happens before the default server timeout is reached, the request ends without a resumption token, the value that a follow-up request sends to continue the turn.

Enabling Resumable Messages (beta header `resumption-2026-10-08`) doesn't prevent this on its own. Set `server_timeout_minutes` to a value from 15 to 29, which lets the turn pause before the 30-minute point.